On his first day at a board-game publisher, a developer is asked to summarize playtest notes from the terminal. He is about to run `ant auth login`, then learns that the company reaches Claude through its Google Cloud project.

The company uses Claude Models on Google Cloud (Anthropic managed), the Anthropic-operated Claude API with Google credentials. `ant auth login` doesn't apply there. With the latest `ant` CLI (1.43.0 or later), he signs in through Google and names the project and workspace:

```bash
gcloud auth application-default login
export ANTHROPIC_GOOGLE_CLOUD_PROJECT="playtest-notes"
export ANTHROPIC_GOOGLE_CLOUD_WORKSPACE_ID="wrkspc_..."
```

If he prefers flags to variables, `--google-cloud-project` and `--google-cloud-workspace-id` carry the same two values. The workspace ID comes from the Claude Console under Settings > Workspaces. Leftover Anthropic credentials such as `ANTHROPIC_API_KEY` outrank these settings and have to be unset.